Testers of a virtual job-fair site report that a failed attempt to enter a booth shows nothing useful, whatever went wrong. The front-end developer wants a different response for each kind of failure. The example error handler in the Zoom plugin's video-sdk/web skill, a partner-built skill in Anthropic's knowledge-work-plugins repository, does this for the Zoom Video SDK for Web by wrapping the join call in try/catch and searching `error.reason` for a keyword:

```javascript
try {
  await client.join(topic, signature, userName, password);
} catch (error) {
  if (error.reason?.includes('signature')) {
    // Regenerate signature and retry
  } else if (error.reason?.includes('Session')) {
    // Show "Waiting for host..." and poll
  } else if (error.reason?.includes('Permission')) {
    // Guide user to enable permissions
  }
  console.error('Join failed:', error);
}
```

A reason containing `'signature'` calls for a fresh signature and a retry, `'Session'` calls for a waiting message and polling, and `'Permission'` calls for guiding the user to enable permissions.